**Firefox in a container, driven by simulated input**

One way to carry out the clicks and keystrokes that Claude requests is to run a browser inside a container and drive it with code that imitates a keyboard and mouse. Anthropic takes this approach with Firefox as the browser and Docker as the container technology. The combination, including the code that simulates keypresses and mouse movements, is Anthropic's computer use reference implementation.